Discovering interfaces in the Zoom Meeting SDK for Android and checking for version drift are handled through a single reference map in the Zoom plugin for Claude, part of Anthropic's knowledge-work-plugins repository. The plugin's "Meeting SDK (Android) Pointers" file (`android.md`) closes its practical guidance by directing readers with either need to `../android/references/android-reference-map.md`.